A 3D-print queue manager has a tool that starts a print job. For its history log, the Python code asks for the tool results after every turn from Claude Opus 5.6, treating the request as a harmless lookup, including on a turn that ended with `max_tokens`.

That call has effects. On the Claude API's Python tool runner (`client.beta.messages.tool_runner(..., stream=True)`, in the beta namespace), `runner.generate_tool_call_response()` executes the tools. Only two stop reasons mean the conversation continues: `tool_use` and `pause_turn`. On any other `stop_reason`, the loop stops right there and never makes the call for that turn.

```python
message = stream.get_final_message()
history.append({"role": "assistant", "content": message.content})
if message.stop_reason not in ("tool_use", "pause_turn"):
    break  # no tool execution for this turn
tool_response = runner.generate_tool_call_response()
```

With the `break` in place, a turn cut off at `max_tokens` does not reach the printer through this call.